An agent built on Claude has a tool that deletes files. If running it for real on every eval case isn't safe, the eval grades which tool calls the model made and what its response said, leaving the downstream effect unmeasured. The same applies to tools that send emails or write to databases, and to tools whose live external state has since changed. This technique is tool stubbing, optionally with canned tool results replayed. It is reserved for those cases; whenever possible, measure real outcomes through the app's real entry point.